**Q: I'm building charts with the initiating-coverage skill from Anthropic's financial-services repo. How good do they have to look? Is there an actual bar?**

Yes. Task 4 (Chart Generation) of the initiating-coverage skill, part of the equity-research plugin in anthropics/financial-services, has a visual-quality checklist with five items. Resolution must be at least 300 DPI. The color scheme must be professional and stay consistent across every chart in the set. Text has to be clear and legible, and no font may be smaller than 9pt. Each chart needs a proper aspect ratio so that nothing looks distorted. Finally, the images must be free of pixelation and artifacts. Two of these limits are numeric: 300 DPI as the minimum resolution and 9pt as the minimum font size.